**Q: Claude in Excel has its own separate quota, right? I figured work in the add-in wouldn't touch my normal Claude limits.**

No, the add-in doesn't come with separate limits. Your use of Claude for Excel is associated with your existing Claude account, the one you sign in with after activating the add-in, and it is subject to the same usage limits as that account. A long modeling session in a workbook falls under those limits like your other use of the account.

Claude for Excel is generally available to Pro, Max, Team, and Enterprise plans. For how the limits work, read the support article "Understanding usage and length limits."